**Reviewing a teammate's pull request: it takes our Claude request from one `cache_control` marker to four. Should I block it on cost grounds?**

The marker count gives you no cost reason to block it. In Claude API prompt caching, a cache breakpoint is a spot in the prompt marked with a `cache_control` parameter, and breakpoints are free. Pricing follows the amount of content written to the cache and read from it, plus regular input tokens for uncached content, so the useful review question is how much text gets cached and read back. One thing to note on the pull request is the ceiling: a prompt can define up to 4 breakpoints, so your teammate's version has used all of them.